**Q: Is there a time limit when Claude Code downloads a web page? We have a slow server, and Claude said the download ran out of time.**

Yes. WebFetch, the tool that Claude Code uses to look things up on web pages, gives a download five minutes. A download fails after five minutes, which is the situation behind Claude saying that the download ran out of time.

The limit is adjustable. Set `CLAUDE_CODE_WEBFETCH_DEADLINE_MS` to change how long a WebFetch download may take. Don't confuse it with `CLAUDE_CODE_WEBFETCH_CACHE_TTL_MS`, which controls something else: how long WebFetch reuses its copy of a page, which is 15 minutes unless you change it.